**Where does `request_id` sit in a failed Claude Tag channel setup response? My code looks inside `error` and finds nothing.**

It's at the top level, beside `type` and `error`:

```json
{
  "type": "error",
  "error": {
    "type": "invalid_request_error",
    "message": "settings.model: must be a model the organization is offered",
    "details": {
      "error_code": "slack_channel_set_up_settings_refused",
      "slack_channel_id": "slch_011CZkZmRt4vNq8sHbYw2KdX"
    }
  },
  "request_id": "req_018EeWyXxfu5pfWkrYcMdjWG"
}
```

The `error` object contains `type`, `message`, and `details`. One level deeper, `details` contains `error_code` and `slack_channel_id`, the ID of the new channel. Note that `type` appears twice: the outer value is `"error"`, and the inner one here is `invalid_request_error`. This shape comes from the Claude Tag API, which is in beta and available to Claude Enterprise organizations only.